Adoption of Enterprise Frontier Safeguards (EFS) on Claude Platform happens one workspace at a time. EFS is Anthropic's beta Zero Data Retention (ZDR) arrangement for eligible organizations, and it doesn't have to be turned on for the whole organization. When it is enabled in one workspace, the others don't change, and that includes any workspace on **Legacy ZDR**.